**Getting `invalid_request_error` from Claude's token counting endpoint on a PDF block with a `file` source. The identical payload creates a message fine. Bug?**

That is expected behavior. The Messages API accepts `image` and `document` blocks whose source is `url` or `file`, but `messages/count_tokens` rejects both source types with an `invalid_request_error`. To get a count, send the PDF's content as base64 instead. In Python, the encoding step looks like this:

```python
import base64

with open("/path/to/document.pdf", "rb") as pdf_file:
    pdf_base64 = base64.standard_b64encode(pdf_file.read()).decode("utf-8")
```

The rule is the same for pictures: an image referenced by `url` or `file` can't be counted, and a base64-encoded one can.